# The git context Claude Code gives Claude

Claude Code supplies Claude with two kinds of git-related context by default. The first is a set of built-in instructions on how to write commits and pull requests, which lives in the description of the Bash tool. The second is the git status snapshot, a picture of the repository that is read when a conversation starts. The snapshot holds five things:

- the current branch
- the main branch
- your git `user.name` value
- the output of `git status`
- recent commits

One Boolean setting, `includeGitInstructions`, governs both pieces together. Its default is `true`. It can go in any settings file: user (`~/.claude/settings.json`), project (`.claude/settings.json`), local (`.claude/settings.local.json`), or the managed settings that an organization deploys. Setting it to `false` removes the built-in instructions and the snapshot alike. A typical reason to do so is that you already have your own git workflow skills.

```json
{
  "includeGitInstructions": false
}
```

Two qualifications apply to the value in the file. Cloud sessions are the first: they never include the snapshot, so a value of `true` does not bring branch and status information into a cloud session. The second is the per-session override. `CLAUDE_CODE_DISABLE_GIT_INSTRUCTIONS` takes precedence over `includeGitInstructions` for a single session, which lets you change the behavior once without editing a settings file.

The snapshot also depends on the system prompt. Replacing the system prompt in a non-interactive `-p` run or in the Agent SDK starts the session without the snapshot even when the key is `true`.